A member who has built a skill or plugin in Claude and wants everyone in the organization to be able to find and use it does not need git to share it. Anthropic's claude.com changelog describes the route for this: the member publishes the skill or plugin to the organization's library, which makes it available across the organization.